**Self-test: progress updates and turn-scoped messages on the Claude API**

**1. Which header enables thinking progress updates, and what is the feature's status?**
The header is `thinking-display-updates-2026-08-18`, and the feature is in beta. It is eligible for zero data retention (ZDR), subject to restrictions on Covered Models.

**2. A team runs `claude-sonnet-5-6`. Can it use this beta?**
Yes. The supported models are `claude-sonnet-5-6`, `claude-sonnet-5-5`, `claude-opus-5-6`, `claude-opus-5-5`, `claude-fable-5-2`, `claude-fable-5-1`, `claude-fable-5`, `claude-mythos-5-2` and `claude-mythos-5-1`.

**3. A request sets `thinking={"type": "adaptive", "display": "updates"}` in the Python SDK. What is a `thinking` block with text in the response?**
It is a progress update, which the application can show to the user.

**4. An agent counts tool-calling steps in which the user saw nothing, treating thinking text as a sign that Claude spoke. What breaks if `display` is `"omitted"`?**
Every thinking block is empty under that setting, so the tally of silent steps comes out wrong.

**5. How long does a turn-scoped system message apply, and how is one written?**
Its instruction lasts until the next user message. It is added to `messages` with `clear_at` set, as below, where `REMINDER` is a string asking Claude to say what it is doing:

```python
{"role": "system", "content": REMINDER, "clear_at": "next_user_message"}
```

An agent that sends such reminders alongside progress updates lists `mid-conversation-system-clear-at-2026-08-21` in `betas` next to the header from question 1.